Two Anthropic organizations can't hold the same Claude Platform user profile at once. If an end customer tries to link a profile that another organization already holds, the Verification Portal makes no link and displays **This partner profile is already linked to a different organization**. Resolving it takes two steps by two parties. First, someone with the admin or owner role in the organization holding the profile removes it under **Linked accounts** in the portal. Then your platform generates a fresh enrollment link and delivers it to the customer.